**Decode before comparing: MCP header validation**

Before a Model Context Protocol (MCP) server checks an `Mcp-Param-{Name}` or `Mcp-Name` header against the matching request body value, it MUST decode the header if it arrived Base64-encoded. The duty to decode also falls on any intermediary or server that needs to inspect such a value. In the Streamable HTTP transport (protocol version 2026-07-28), an encoded value is recognized by two case-sensitive markers, which MUST be written exactly as shown and in lowercase: it begins with `=?base64?` and ends with `?=`.